**Reasoning used on one path, skipped on the other**

Claude Fable 5.1 picks up a conversation from Claude Fable 5 and reads the older `thinking` blocks. Send a conversation the other way and Claude Fable 5 answers without the reasoning Claude Fable 5.1 wrote, although those blocks stay in the client's history. Both Claude API requests succeed, as of 2026-09-03. The factor that separates them is the direction of the model switch: the first is an upgrade and the second a downgrade.